**"Dismiss stale pull request approvals when new commits are pushed" and Claude Approvals**

**Dismiss stale pull request approvals when new commits are pushed** is a GitHub setting that a repository admin can turn on. For Claude Approvals, it makes the check title **Claude's approval still stands; dismiss it** appear less often. The setting has a cost: GitHub then dismisses everyone's earlier approvals on most pushes, not only Claude's, so reviewers may have to approve again.